**`allowManagedHooksOnly` in Claude Desktop SSH sessions**

`allowManagedHooksOnly` is a Claude Code managed settings key that limits a session to the hooks an organization deploys. For Claude Desktop SSH sessions, which run Claude Code on a remote machine, an administrator sets it to `true` in the managed settings on that remote machine, not on users' computers. A new session must be started after the change.

```json
{
  "allowManagedHooksOnly": true
}
```